**How many people did Pacific Community Ventures' voice survey actually reach with Claude?**

Close to 300 small business workers, in a single nationwide survey, according to the Claude case study on Pacific Community Ventures (PCV). That was PCV's most recent worker voice survey at the time, run with Claude as the engine, and it fed a research paper on job quality. Chief Data Officer Sachi Shenoy compared it with a focus group of 12 people that the same team had run over several weeks two years earlier. "An effort like that would have been nearly impossible for a relatively small team," she said. "Now we're surfacing the same depth of information from 300 people in a much shorter amount of time."